**Q: I just ran the Promptfoo evaluation for the Text-to-SQL cookbook in Anthropic's claude-cookbooks repo without changing anything, and a few tests failed. I'm guessing that's expected and I didn't necessarily break something?**

Your guess is right: some failures are expected. The authors of the Text-to-SQL with Claude cookbook say so in the README of its evaluation suite: "Not every test will pass out of the box - we've designed the evaluation to be moderately challenging." A run of the unmodified Promptfoo suite that ends with some failing tests is therefore consistent with how the evaluation was built. The same README does ask you to follow its instructions, specifically the prerequisites about required packages, so it is still worth confirming that those are in place.